**A startup request to Claude that should appear in your traces**

Picture a service that sends a request to Claude as soon as it boots, and you want that request recorded as an OpenTelemetry span along with the later ones. The step that must already be finished at that moment is registering the component that builds spans and hands them to your exporter. OpenTelemetry calls this component the tracer provider. The Anthropic SDK's rule for setup order is to register it ahead of the earliest call that you want to trace, which in this service means ahead of the startup request.